Two technicians at a school district share the work of managing staff computers. One wants to send the Claude Desktop inference provider settings to each whole device, and the other wants to attach a few extra settings to individual teacher accounts on the same machines.

When an exported Claude Desktop configuration is pushed through MDM (device management software such as Jamf, Intune or Group Policy) to macOS or Windows, all of a device's managed keys belong in one location, preferably the machine location. On macOS that is `/Library/Managed Preferences/com.anthropic.claudefordesktop.plist`, and on Windows it is `HKLM\SOFTWARE\Policies\Claude`. Splitting keys fails plainly on Windows, where the app ignores user policy in `HKCU` once machine policy is present. The technicians merge their settings into one configuration and deploy it to the machine location.